**Admin API rate limits and Compliance Access Keys**

The Admin API's rate limits govern plugin reads even when the credential is a Compliance Access Key. Such a key, holding `read:compliance_org_data` while the Compliance API is on, can list or retrieve a Claude Enterprise organization's plugins, versions and plugin marketplaces through the Plugins API. Each of those calls is counted against the Admin API's limits. None of them is counted against the Compliance API's limits.